**Q: I'm adding a weak-connection warning and a "who's talking" label to our Zoom web embed. I planned to warn only at network level 1 or below. Does that match the scale?**

A: It does. In Client View, the full-page option of the Zoom Meeting SDK for Web, the `onNetworkQualityChange` event delivers `{level, userId, type: 'uplink'}`, with a level from 0 to 5. Levels 0-1 are bad, 2 is normal and 3-5 are good. The Zoom plugin's zoom-meeting-sdk-web skill uses the same threshold:

```javascript
ZoomMtg.inMeetingServiceListener('onNetworkQualityChange', (data) => {
  if (data.level <= 1) {
    console.warn('Poor network quality');
  }
});
```

For the label, listen to `onActiveSpeaker`. That event delivers an array of `{userId, userName}` objects, where `userId` is a number and `userName` is a string.